**Can a missing deny rule block me from running the code-modernization commands?**

No. Check 7 of `modernize-preflight`, which looks for a rule protecting legacy code from edits, reports ✅ or ⚠️, never ❌, and changes no command's verdict. You get ⚠️ when no rule is found or a symlink's target is not covered. Preflight then prints this for the project's `.claude/settings.json`:

```json
{ "permissions": { "deny": ["Edit(/legacy/**)"] } }
```

It adds `Edit(//<real path of the target>/**)` when `legacy/$system` is a symlink. On ✅, if a rule is a bare `Edit`, it notes that this also blocks `analysis/` and `modernized/`, where commands write. Only the file and the rule are quoted, because user settings can hold credentials.